`"display": "summarized"` is an option in the `thinking` parameter that makes the API return a summary of Claude's thinking. It matters on Claude Sonnet 5.5 because the default there, `"omitted"`, returns thinking blocks whose text is empty. Any request that prints or inspects the model's extended thinking should therefore include it. In the Anthropic Python SDK:

```python
response = client.messages.create(
    model="claude-sonnet-5-5",
    max_tokens=16000,
    thinking={"type": "adaptive", "display": "summarized"},
    messages=messages,
)
```

What comes back in the thinking block is a summary of the reasoning.